A ticketing company's refund-analysis agent stops partway through its work. The notification endpoint replies quickly as intended, but the hosting process shuts down just after responding and takes the unfinished job with it.

For a webhook-driven worker in a Claude Managed Agents self-hosted sandbox, the drain is the loop that claims items from Anthropic's work queue and executes their tools on your infrastructure. It runs in the background, and the process has to stay alive until it finishes. How to launch it depends on the SDK language:

- **Python:** call `asyncio.create_task(drain())`, where `drain()` is your polling coroutine, and keep a reference to the task if your framework may garbage-collect it.
- **TypeScript:** start it as a detached promise.
- **Go:** run it in a goroutine off `context.Background()`.

The drain is detached in all three because a session run outlasts the webhook delivery timeout.